# Claude Desktop on Windows: the third-party changes of v7.37095.0

Claude Desktop v7.37095.0 (2026-11-24) changed several things for third-party (3P) deployments on Windows. They are easiest to follow by separating the Windows side from the WSL distribution.

Code sessions in WSL gained connectors, a person's own MCP servers and some of the app's own tools. All of these run on Windows and not inside the WSL distribution, and they follow the MCP settings and tool policy that a local session follows.

Outside WSL, the release changed how Claude Code reads the registry key `HKLM\SOFTWARE\Policies\ClaudeCode`. The key behaves like `managed-settings.json` in that it can replace some of Desktop's managed settings. Putting `"parentSettingsBehavior": "merge"` in each of the two that you have usually prevents the replacement. Invalid JSON in the key stops Claude Code from starting.

Storage moved for new profiles only. On Windows 10 (21H2 and later) and Windows Server 2022, a new Claude profile keeps its data in `%LOCALAPPDATA%\Claude-3p`, outside the app package. The Microsoft Store version was excluded, and existing profiles stayed where they were.

One general Code change also touches WSL. Two keys in Claude Code's managed settings, `disableRemotePreviewScripts` and `disableBrowserExternalNavigation`, were extended to the Files pane. Where either is `true`, the pane shows `.html` files from WSL and SSH sessions as code. A new settings file for this purpose needs the merge key to keep Desktop's policy:

```json
{
  "parentSettingsBehavior": "merge",
  "disableBrowserExternalNavigation": true
}
```